**I switched off one of our Claude API keys last week. Can I bring it back from a script?**

Yes, provided the key is disabled and not archived or expired. The Claude API has an Enable API Key endpoint for this: send `POST /v1/organizations/api_keys/{api_key_id}/enable`, putting the key's ID where `{api_key_id}` appears. The key is turned back on and its `status` becomes `active`.

Two limits apply. A key that has been archived or has expired can't be turned back on, so this call won't revive it. A disabled Admin API key is also an exception: the Console is the only place where it can be turned back on, so a script calling this endpoint won't work for that kind of key.